**`elicitation/create` inside Multi Round-Trip Requests**

`elicitation/create` is the method of an elicitation entry in `inputRequests`, the map a Model Context Protocol (MCP) 2026-07-28 server returns when it needs more input through Multi Round-Trip Requests (MRTR). This entry asks for a username with a form:

```json
"github_login": {
  "method": "elicitation/create",
  "params": {
    "mode": "form",
    "message": "Please provide your GitHub username",
    "requestedSchema": {
      "type": "object",
      "properties": {
        "name": { "type": "string" }
      },
      "required": ["name"]
    }
  }
}
```

The client replies in `InputResponses`, its map of answers, under the same key:

```json
"github_login": {
  "action": "accept",
  "content": { "name": "octocat" }
}
```